Risotto's Claude marketplace listing says the plugin lets users resolve, escalate, and comment on requests without leaving their client. The listing describes the result as "making Risotto a native part of how your agents triage and act on requests". It also states that scoped permissions and full audit logging are built in.